Sorbet, the Ruby type checker, covers nearly all of a public library's hold-request system. The exception is a new call asking Claude for read-alike suggestions, where the messages are written as bare hashes.

Hashes work in the Anthropic Ruby SDK, but they are not typesafe. The SDK ships comprehensive RBI definitions (Sorbet's type description files) and offers two typesafe routes. One builds each message with `Anthropic::MessageParam`. The other builds a whole `Anthropic::MessageCreateParams` object and splats it into the call.

```ruby
anthropic = Anthropic::Client.new
anthropic.messages.create(
  max_tokens: 1024,
  messages: [Anthropic::MessageParam.new(role: "user", content: "Hello, Claude")],
  model: Anthropic::Model::CLAUDE_OPUS_5_6
)

params = Anthropic::MessageCreateParams.new(
  max_tokens: 1024,
  messages: [Anthropic::MessageParam.new(role: "user", content: "Hello, Claude")],
  model: Anthropic::Model::CLAUDE_OPUS_5_6
)
anthropic.messages.create(**params)
```

The two calls are equivalent to the hash version, so the library's developer can pick whichever reads better. The SDK itself has no dependency on `sorbet-runtime`.